**Q: Someone told me a single false alarm is enough to kill a proposed detector in the healthcare fraud-detection skill. Is it really that strict?**

It is. The false-positive sweep is gate 3 of the five scrutiny gates in the propose-detectors step of the anthropics/healthcare fraud-detection skill. The candidate detector's SQL predicate is run against the corpus's clean claims, and `PROPOSE-DETECTORS.md` states the rule as "≥1 hit → reject". One hit on a clean claim therefore rejects the candidate, and only a predicate with zero hits there passes the gate. For each deterministic proposal that is reported, the sweep result appears in `proposed-detectors.md` alongside the SQL predicate and the citation.